A small agency's operations lead watched a freelancer ask Claude aloud to build a spreadsheet and carry on chatting while it was made. She wants to know who else could do that, and where. The capability is giving Claude tasks in voice mode: asking it to make or update things like documents, presentations, and spreadsheets while the person keeps talking. It is available on Pro, Max, Ultra, and Team plans, so the agency's Team plan qualifies. It works on Claude Mobile, Claude Desktop, the web, and CarPlay. It isn't available on Free or Enterprise plans, even though voice mode itself is offered on all plans, so an intern on a Free account can converse but not assign tasks. It also isn't available in Claude for Apple Watch.